Students in a network-security course ask an embedded assistant about lab exercises. The site's code assumes every reply contains an answer and prints whatever comes back, a design that the developer now has to revisit before adopting Claude Haiku 5.5.

Claude Haiku 5.5 runs safety classifiers that can decline a request. A Messages API response signals this in `stop_reason`, the field that says why the model stopped:

```json
"stop_reason": "refusal"
```

The application must check for that value and act on it, for example by showing the student a clear notice and inviting a reworded question. Claude Haiku 5.5 has no server-side fallback, so the platform does not pass a declined request to another model. Whatever happens after a refusal is up to the developer's own code.